**`PUT /api/v1/dashboard/{id}` and `PUT /api/v1/notebooks/{id}` (Datadog API)**

Both of these Datadog endpoints perform a full replace, not a partial update. The endpoint reference in the datadog-api skill of Anthropic's claude-tag-plugins repository gives the working pattern for dashboards as "GET → mutate → PUT the whole doc" and says notebooks carry the same caveat. For a dashboard, the sequence looks like this:

```
GET /api/v1/dashboard/{id}
PUT /api/v1/dashboard/{id}
```

Between the two calls, the fetched document is edited, and all of it is sent back.